**What is Slint AI Plugins? I came across the name and have no idea what it does.**

Slint AI Plugins is a plugin listed in the Claude marketplace. According to its listing, it "Enhances Claude's ability to work with, debug, and build Slint GUI applications." GUI stands for graphical user interface, so the plugin is aimed at people who make applications with Slint and want Claude's help with that work.

The listing's description names three activities: working with Slint GUI applications in general, debugging them, and building them. Someone who has an existing Slint application with a bug falls within that description, as does someone building a new one. That wording is the listing's own claim about the plugin, and the listing page offers an "Add to Claude" link.